At a community college, an IT technician is building a tool that changes instructors' Zoom licenses at the start of term and deactivates accounts for those who leave. She asks what permissions her app should request. The rest-api skill of the partner-built Zoom plugin for Claude, in Anthropic's knowledge-work-plugins repository, has a user management doc that lists this among its pitfalls: "Admin-only scopes needed for many user operations."

Scopes are the permissions a Zoom app is granted, and the doc warns that many user operations in the Zoom REST API require admin-only ones. It says many operations, not all, so she should check each operation her tool performs. For the setup itself, the plugin offers the `/setup-zoom-oauth` workflow, which helps choose the auth model, scopes and redirect flow for a Zoom app.